**What must my follow-up requests contain so the MCP tool list fetched earlier gets reused? And can I dictate the list myself?**

Two things keep it in use after you add an MCP connector server mid-conversation, a beta of the Claude Messages API. First, return the assistant message unchanged, including the `mcp_tool_listing` block, which records the tools the API fetched from the server. Second, go on sending both beta headers: `inline-tools-2026-09-15` and your single `mcp-client` header (`mcp-client-2026-09-15` or `mcp-client-2026-11-21`). With both conditions met, the API reads the list from that block and doesn't ask the server again. As for supplying the list yourself, pinning the MCP server's tool list is the mechanism for that.